Effort is not a strict token budget. On Claude Platform this parameter signals how many tokens Claude should be inclined to spend, without fixing a number it must stay under. A sufficiently difficult problem still prompts Claude to think at a lower effort level, though less than the same problem would at a higher one. For models where adaptive thinking is available, effort is the recommended way to control how deep the thinking goes.